**A narrow window keeps an MCP App view in the conversation**

Sometimes Claude's side panel, the area next to the conversation on the web and in Claude Desktop, is unable to open. A narrow window is one cause, and a conversation in which the panel isn't available is another. An MCP App view that asked to appear there automatically remains inline in those situations, so keep the app working without the panel. The automatic request comes from the `preferredDisplayMode` field, given the value `fullscreen` in `_meta.ui` of the view's `ui://` resource.